Only trusted servers belong in the `mcp_servers` list of a Messages API request that gets images from Model Context Protocol (MCP) tools. The reason is ordering: Claude sees a tool's image first, and application code can examine it only afterward. A screenshot or chart from a server could carry written text meant to steer Claude. This threat is called indirect prompt injection, and it applies to images delivered through the beta MCP connector under `mcp-client-2026-11-21`.